**Is there a way to see compliance review cases and send a response to one from the Anthropic Python SDK?**

Yes, through the beta resource `client.beta.compliance.review.cases`, which has three methods. `list(**params)` calls GET /v1/compliance/review/cases and returns a `SyncPageCursor[BetaComplianceReviewCase]`. To open a single case, `retrieve(case_id)` calls GET /v1/compliance/review/cases/{case_id}. To answer it, `respond(case_id, **params)` calls POST /v1/compliance/review/cases/{case_id}/respond. Retrieving and responding each return a `BetaComplianceReviewCase`.

```python
cases = client.beta.compliance.review.cases.list()
case = client.beta.compliance.review.cases.retrieve(case_id)
answered = client.beta.compliance.review.cases.respond(case_id, **params)
```